Tomás has a rough idea for a tutoring marketplace but hasn't decided which features it needs or how the parts should fit together. He wants to think it through with something before building starts.

Lovable, which turns plain-language descriptions into software, added a step for this. According to Anthropic's case study on the company, Lovable's first version took instructions and carried them out. Chat-based planning came later: people work through what to build and how to structure it before any code is written. Tomás could use that conversation to settle the scope and structure of his marketplace first.

As the planning layer matured, the case study says, the product began to feel like a partner. CEO Anton Osika put it this way: "We start seeing Lovable more as a co-founder than an AI software engineer."